How should a telecom provider's assistant show three mobile plans side by side, and show them again when the customer reopens the chat next week? An architect facing that question can follow the pattern that, according to Anthropic's "A guide to the anatomy of effective commerce agents" (September 2, 2026), has held up: make each UI component a tool.

The flow has three steps. The model calls a presentation tool such as `present_products`, `present_itinerary` or `present_plan_comparison` with typed arguments. The server validates and enriches the call and emits an event. The client then renders it. For the plan table, the call would be `present_plan_comparison`. Reloading is simple because the components are tool calls, already sitting in the messages array in native format, so an old conversation needs no re-parsing.